`requires_action` and `budget_reached` are two conditions of an `idle` Claude Managed Agents (beta) session under which a `user.message` returns 400. Each has its own fix:

- **`requires_action`:** tool calls are waiting on the client. Answer them, then send the message. With async tools, the message is usually accepted even in this state.
- **`budget_reached`:** the session has hit its budget. Raise or remove the budget, then send the message. A budget's amount is in cents, so `"500"` is $5.